Marcus is giving a live coding demo on a borrowed laptop and does not want anything added to the owner's VS Code during his hour on stage. He also prefers not to edit the owner's configuration files and then have to undo the change.

Claude Code has a per-session override for this: the environment variable `CLAUDE_CODE_IDE_SKIP_AUTO_INSTALL`. When it is set to `1`, Claude Code skips installing the Claude Code IDE extension for that session. The skip holds even when the global config key `autoInstallIdeExtension` is `true`, its default, which normally lets `/ide` install the extension from an external terminal.

```bash
CLAUDE_CODE_IDE_SKIP_AUTO_INSTALL=1 claude
```

Because the variable covers one session, the laptop owner's `~/.claude.json` stays untouched. A lasting change would instead mean setting `autoInstallIdeExtension` to `false` in that file.